**Two practices for a better legal memo draft**

"Add an example to match" and "ask it to flag uncertainty" are two practices that improve a legal research memo from Claude Cowork. For the first, drop a memo you like into the working folder, and Claude matches its structure, citation style and voice. For the second, add "flag anything you're not confident about" to the prompt, which shows you where to look first when reviewing the draft.